**Can one long-lived VM host the desktop for all sessions, with my agent script running inside it and my home folder mounted for convenience?**

Change all three parts before using anything other than a throwaway machine. For the beta computer toolset in the Python and TypeScript SDKs, isolate the desktop like this:

- Give each session a dedicated container or VM with minimal privileges.
- Put no credentials in it and mount nothing from the host, which rules out your home folder.
- Install just the applications the task calls for.
- Keep the code that calls the Claude API outside the container or VM, so your agent script lives elsewhere.

The SDK doesn't set up this isolation. It belongs to your deployment.